To split reasoning from advice, a houseplant-care app scans Claude's streamed output for phrases like "So my recommendation is" and cuts there. The guess fails whenever the wording changes.

The Claude API stream already marks the boundary. With `thinking={"type": "adaptive", "display": "summarized"}`, a Python loop over `client.messages.stream` needs two event types. A `content_block_start` event signals a new block and names its kind, such as `thinking` or `text`, in `event.content_block.type`. A `content_block_delta` event carries the next piece of content in `event.delta`.

```python
for event in stream:
    match event.type:
        case "content_block_start":
            print(f"\n[{event.content_block.type}]")
        case "content_block_delta":
            delta = event.delta
            match delta.type:
                case "thinking_delta":
                    print(delta.thinking, end="", flush=True)
                case "text_delta":
                    print(delta.text, end="", flush=True)
```

The app can open a new panel on each start event and fill it from the deltas. A `thinking` block is optional, so the first start event may say `text`.